Renée runs finance operations at a logistics firm on Claude Enterprise, and her CFO wants last month's Claude cost split by department. She downloaded the spend CSV and found one row per member, with nothing totaled by team.

That file is per member by design. For usage and cost by group, the Analytics API is the direct route: it breaks both down by group and feeds them into her own finance tooling, which suits reconciliation and chargeback. A Primary Owner generates the key, so Renée needs to ask that person first. The analytics dashboard offers a group filter in its Skills view, which helps when the question is about skills. For a group view of anything else, she joins the spend CSV to the company's group mapping, matching each member to a group and then summing.